Players of a text adventure game built on Claude Opus 5.5 chat for hundreds of turns. Whenever a player enters a new region, the game rewrites the main instructions at the top of the request, and the next call reuses none of the cached conversation.

Prompt caching in the Claude API is a prefix match, and the top-level `system` parameter renders before `messages`. Editing it changes the prefix ahead of the whole conversation history, so every cached turn is re-processed uncached.

A mid-conversation system message avoids that. It is a `role: "system"` entry appended to `messages[]`, after the player's latest user message:

```json
{"role": "system", "content": "The player is now in the salt marshes."}
```

Because the entry sits after the history, the cached prefix stays intact. Claude Opus 5.5 supports it with no beta header, on platforms where the feature is available; Claude Sonnet 5 does not.